`output_quality` and `expectation_results` are two keys of `comparison.json`, the file written by the blind comparator of skill-creator in Anthropic's claude-plugins-official repository. Both have an entry for each compared output, A and B. In `output_quality`, an entry has a `score` and lists of `strengths` and `weaknesses`. In `expectation_results`, an entry has `passed`, `total`, `pass_rate` and `details`, whose items carry `text` and `passed`. Output A's `output_quality` entry in the example:

```json
"A": {
  "score": 9,
  "strengths": ["Complete solution", "Well-formatted", "All fields present"],
  "weaknesses": ["Minor style inconsistency in header"]
}
```